An operations director has to justify a maintenance technology budget, and the finance team wants a number. How much faster do faults get fixed, and does the approach change anything beyond speed?

Anthropic's customer story on IFS Nexus Black, which builds AI-powered software for industrial companies, gives two headline results. The first is that, with Claude, IFS Nexus Black resolves faults in assets at a plant, site or in the field 25% faster, using AI that works for engineers in the field. The second is that it helps manufacturers move from reactive repairs, where technicians respond after something has gone wrong, to predictive maintenance, where failures are anticipated before they happen. The story's example of that shift is William Grant & Sons, which it says is set to save millions annually at one distillery site. The director can cite the 25% figure as that story's claim.